**`oidc.id_token_signed_response_alg` (Claude apps gateway)**

`id_token_signed_response_alg` names the signing algorithm that the Claude apps gateway expects on the id_token, the OpenID Connect token that identifies a developer who signs in. The field is optional in `gateway.yaml`, and its default is `RS256`. Set it when your identity provider signs id_tokens with ES256, PS256 or EdDSA.

```yaml
oidc:
  id_token_signed_response_alg: ES256
```